While tuning a Claude-powered email triage tool, a developer wants the results page to include a telling excerpt from each failed case, plus the judge's comments. Some of those failures come from the test split, the cases reserved for held-out scoring.

In a hillclimb, the iterative eval loop on Claude Platform, the session that proposes changes also builds the page and must not see held-out content. A custom results page beyond `report.html` therefore links to a test-split transcript, artifact or judge explanation, and the session never opens, quotes or embeds it. Excerpts are restricted as well: transcript lines appear on the page only where a round's `change.md` already quotes them. The triage page ends up with links for the test failures, which the developer can follow, and reuses only quotes already present in `change.md`.